**A `ValueError` for a missing Bedrock region in Python**

Anthropic's Python SDK raises `ValueError` when its Amazon Bedrock client for Claude, `AnthropicBedrock`, cannot work out which AWS region to use. With no region passed in code, it looks at the `AWS_REGION` / `AWS_DEFAULT_REGION` environment variables, and after that at the region of the boto3 session or AWS profile, which includes `~/.aws/config`. Supplying a region in any of those places avoids the error, and so does passing the `aws_region` argument:

```python
from anthropic import AnthropicBedrock

client = AnthropicBedrock(aws_region="us-west-2")
```